**Q: If I update the Flutter package for the Zoom Video SDK, everything underneath it stays in sync, right?**

No, that assumption is the one the Zoom plugin warns against. The partner-built Zoom plugin for Claude, in the GitHub repository anthropics/knowledge-work-plugins, includes a Version Drift troubleshooting page for the Flutter Zoom Video SDK. It states: "Flutter wrapper, native SDKs, and docs can drift independently." Three separate things are involved: the Flutter wrapper, the native SDKs, and the documentation. Any one of them can change without the other two changing to match, so what the docs describe may differ from what the wrapper or the native SDKs contain. The page follows that warning with an upgrade checklist.